**Q: Our budget is tight. What's the safest way to add people to our Claude Team plan without going over the seats we bought?**

Invite them by email. On both Team and Enterprise plans you do this under Organization settings > Members, and every pending invitation uses one of your purchased seats, so unanswered invitations count against your total as well. The other routes behave differently when seats run out. With an invite link, or with organization discovery (which prompts staff on your email domain to join when they sign up), each new joiner can add a paid seat automatically after the purchased ones are used. Email invitations are the method that keeps you within the number you paid for.